The value `2026-10-21` shows up in the Claude API reference's sample call for listing a Claude Enterprise tenant's RBAC (role-based access control) Groups. It is sent in a header, written in curl as follows:

```bash
-H 'anthropic-version: 2026-10-21'
```

That header is `anthropic-version`, which `GET /v1/organizations/rbac_groups` (List RBAC Groups) defines as an optional string. This beta organization endpoint is part of the RBAC Groups API, which no organization type other than Claude Enterprise has access to.